`analyze-poptin-email-campaigns` is one of the two skills in the Email Campaigns & Newsletters - Poptin plugin, which is listed in the Claude marketplace. The skill has two listed jobs: it reviews how Poptin email campaigns have performed, and it inspects saved segments. For both jobs it uses the connected Poptin account. Creating, sending and scheduling campaigns are listed under the plugin's other skill, `manage-poptin-email-campaigns`.